**Pre-upgrade checklist for MCP tunnel images?**

*Private registry plus custom images for a forward proxy. Claude Enterprise MCP tunnel stack. What has to happen before I upgrade?*

Both conditions add a task, and both tasks come before every upgrade.

Because you run from your own registry, copy the new release's images into it first.

Because you built images for a forward proxy, build them again on the new release and pin the resulting digests. An upgrade keeps the digests that you pinned, so the upgrade alone won't move those images forward. The rebuild means repeating only the five steps for adding the forward proxy's CA to the images.

An install with just one of these conditions needs just the matching task.